# Worked example: a data migration that outlives Claude's turn

An operations agent on the Claude API has two custom tools, `dry_run_migration` and `apply_migration`. It uses async tools on a model that supports them: slow calls get a running result at once and a late result when the work is done.

**Step 1.** The user asks for a dry run. Claude calls `dry_run_migration`, and the application replies:

```json
{
  "type": "tool_result",
  "tool_use_id": "toolu_01",
  "content": "Started job 7. The dry run is still running.",
  "status": "running"
}
```

**Step 2.** Claude's response has text for the user, a `stop_reason` of `end_turn` and no tool call. That is a normal event. The loop sees that `toolu_01` is still running and stays alive, since exiting here would mean that the dry run's outcome never gets sent.

**Step 3.** No wait call is pending, so the application just waits for job 7. The response in step 2 wasn't empty, so the late result can be the only thing in the next `user` message.

**Step 4.** Claude's response to that message can end the turn again or call tools. Suppose it calls `apply_migration`. The previous message had the `user` role, but it carried tool output, and it doesn't count as the user approving a risky call. The application's own approval check still decides whether the migration runs.

**Step 5.** In rare cases Claude repeats a tool call without using the late result. A second `apply_migration` would change data, so the tool looks up existing work first. It returns the job that's in progress, or the stored result of a finished job, and starts nothing new.

**Step 6.** The loop exits when no call is running.